A voice network specialist is setting up a new Zoom sub account for a regional branch. She has to attach phone trunks, hand out numbers and manage the list of countries for internal call-outs, all from a provisioning script.

The matching permission, or classic OAuth scope, is `sip_trunk:master`. The classic scopes reference in the Zoom plugin's oauth skill (`anthropics/knowledge-work-plugins`) describes it as "View and manage sub account's SIP trunk information". Its associated APIs fall into groups that follow her work:

- **Trunks:** List SIP trunks, Assign SIP trunks, Delete a SIP trunk.
- **Configuration:** Get SIP trunk configuration, Assign SIP trunk configuration.
- **Numbers:** Assign numbers, List SIP trunk numbers, Delete all numbers.
- **Internal numbers:** adding, listing, updating and deleting them.
- **Internal call-out countries:** adding, listing and deleting them.